An analyst on a developer-experience team tallies how often engineers send Anthropic reports about Claude Code and how often they hand it files. Her totals come out lower than what the engineers remember, and she suspects a bug in her query.

The query may be fine. She is reading two types from the Compliance API feed at `GET /v1/compliance/activities`. `ccr_session_feedback_submitted` records a user sending Anthropic feedback on a Claude Code session together with part of the session's transcript, or with the ID of a model response in it. `ccr_session_file_added` records a user adding a file to a Claude Code session.

Neither type is exhaustive. Not every such feedback report produces the first activity, and not every added file produces the second. She should present both counts as partial, and a missing event does not show that nothing was sent or added.